"Will all our stored snapshots turn into junk when the signature key changes?" A developer at a wedding-photography platform raises this in a planning meeting and suggests wiping them to start clean.

Wiping is unnecessary. The snapshots are checkpoints, signed statements covering every entry in the organization's Access Transparency transparency log (a beta feature of Claude Platform's Compliance API). A planned rotation of the log's signing key leaves both kinds usable:

- **Saved checkpoints** remain valid starting points. The proof that the log only grew from a saved checkpoint to a new one does not depend on which key signed the saved one.
- **Archived checkpoints** keep verifying, because earlier keys stay listed in the verifier key set.

In Anthropic's `axt-verify` tool, an archive signed by a retired key is passed with `--from-trusted` rather than `--from`.